The Claude Code Action custom automations documentation carries a warning about GitHub context variables in the `prompt` input: "Titles, descriptions, comments and branch names can come from people without write access." Its advice is to pass only numbers, such as the PR or issue number, and let Claude read the rest with its tools. The documentation says this matters especially in a public repository.

```yaml
- uses: anthropics/claude-code-action@v1
  with:
    prompt: |
      Review PR #${{ github.event.pull_request.number }} for performance issues.
    anthropic_api_key: ${{ secrets.ANTHROPIC_API_KEY }}
```